**Q: What is the `shared/replies.md` file in the Claude for Manufacturing plugin for?**

It holds the reply rules that all of the plugin's skills have in common. Claude for Manufacturing lives in the GitHub repository anthropics/claude-plugins-official, and the file's path there is `plugins/claude-for-manufacturing/shared/replies.md`. Its title is "What a reply holds — documents, records, memory and names", and it is marked "Shared across every skill." The file sets four rules about two things: what goes in front of the person, and where things are kept. A skill that writes a quote and a skill that reports the morning numbers therefore work from the same instructions on documents, records, memory and names.